Fast mode, message threads, and Claude Managed Agents sessions have a limit in common on Claude Platform: none of them can be paired with the half-price, 24-hour processing route. A developer counting on that 50% discount should confirm that the workload uses none of the three. Most other cost levers, prompt caching among them, do work together with that route, which is the Batch API.